`anthropic_beta_effective_spend_limits` is a data source in the Anthropic Terraform provider, whose source address is `anthropics/anthropic`. It reports each organization member's effective spend limit and their spend so far, per period. The results arrive as rows in `items`, a read-only list attribute. The provider is in public beta: it is pre-release software, and continued development may bring breaking changes that require updates to a configuration.

```hcl
data "anthropic_beta_effective_spend_limits" "all" {}
```